# Code review: telemetry and log configuration after Claude Code 2.1.332

A teammate submitted this outline of a monitoring setup for Claude Code desktop sessions and a self-hosted runner. It was written before version 2.1.332 (November 25, 2026).

```text
dashboard filter:  service.name = "claude-code"
message panel:     reads message text from tool_input
log scrubber:      match "oat01-"
```

**Comment on the filter.** The release changed the default OpenTelemetry `service.name` of desktop Code tab sessions to `claude-code-desktop`, so a filter keyed on `claude-code` needs updating. The alternative is to keep the old name through an environment variable:

```bash
export OTEL_SERVICE_NAME=claude-code
```

**Comment on the message panel.** For text that Claude sends through SendUserMessage or Cowork's message tool, 2.1.332 reduced `tool_input` to the length of the text unless response logging is on. If the panel should show the words, switch response logging on:

```bash
export OTEL_LOG_ASSISTANT_RESPONSES=1
```

With response logging on, the same release also added an `assistant_response` event for that text, which the panel can read.

**Comment on the scrubber.** On the self-hosted runner, the prefix of `CLAUDE_CODE_OAUTH_TOKEN` can end in `oat02-` as well as `oat01-` since this release. A rule that matches only `oat01-` misses the second form. Match both, and mask the whole value. Proxy rules that match `oat01-` need the same update.

**Revised outline:**

```text
dashboard filter:  service.name = "claude-code" or "claude-code-desktop"
message panel:     reads assistant_response events (response logging on)
log scrubber:      match "oat01-" or "oat02-", mask the whole value
```